**Why truncating sandbox output does not stop exfiltration in MCP**

Trimming what a sandbox prints is not enough, on its own, to prevent exfiltration when a model-written script moves data between Model Context Protocol (MCP) servers. Consider log messages from a logging server placed into ticket titles on a ticketing server: to the second server, the first server's results are untrusted input. Whatever input review the host performs on direct tool calls should also be performed on the calls it brokers for the script. In programmatic tool calling, or code mode, this concern goes by the name cross-server data flow.